In a Claude conversation that keeps getting longer, the prompt cache breakpoint can advance without being repositioned by hand. Setting a single `cache_control` field at the top level of the request puts the breakpoint on the last cacheable block, and it shifts forward as more of the conversation is added. Claude Platform names this mode automatic caching.